How long a program should be willing to wait on a streamed Claude API response is a question for the application's developer. An interactive chat window and a background report generator may well answer it differently. Streaming by default gives a Python SDK request timeout protection, and the developer is still expected to choose limits that suit the application. The best practice is called "use timeouts".